**Reading "Manual", "Auto", "Skip" or a grayed-out entry in Cowork**

A picker below the Claude Cowork message box that reads "Manual", "Auto" or "Skip" is showing a short label for when Claude will ask permission. "Manual" stands for **Manually approve**, "Auto" for **Automatically approve**, and "Skip" for **Skip all approvals**. An entry shown in gray is one that the currently selected model can't be used with. Together these three entries are Cowork's approval modes, as they appear on accounts where **Chat** and **Cowork** are separate options.